**What is a federation issuer, and can I audit changes to one?**

*I've inherited our Compliance API integration and keep seeing "federation issuer" in type names.*

An OIDC federation issuer is a registration of an external identity provider. Once the issuer is created, federation rules can trust that provider for workload authentication. A federation rule is what lets tokens from the issuer authenticate as a service account, a user or an OAuth app.

You can audit issuers through three activity types in the feed at `GET /v1/compliance/activities`: `platform_federation_issuer_created` when one is registered, `platform_federation_issuer_updated` when it is changed, and `platform_federation_issuer_archived` when it is archived. Supply them in the `activity_types[]` query parameter to see issuer events alone.